A backfill reaching three months into the past cannot use the update-time sort on the Claude Compliance API's remote session list (`GET /v1/compliance/apps/sessions/remote`, for sessions that run in the cloud). Under `order_by=updated_at`, a first-page `updated_at.gte` or `updated_at.gt` bound more than 30 days ago is rejected with a 400. Older sessions are read by listing in the default order, which is `order_by=created_at`.